Looking up a Bundle's attachment to a Slack channel or workspace in Terraform takes two identifiers, which can be told apart by prefix. A value beginning with `capp_` names the Bundle and goes in `bundle_id`. A value beginning with `btgt_` names the Bundle Target, which is the attachment itself, and goes in `target_id`. These two Strings make up the whole Required part of the schema for `anthropic_beta_claude_tag_bundle_target`, a data source of the Anthropic Terraform provider (`anthropics/anthropic`).

```hcl
bundle_id = "capp_..."
target_id = "btgt_..."
```